**I figured an SDK is a thin wrapper and a batch is just many calls, so neither changes how resuming works. Wrong?**

Wrong on both counts. The SDK and the Message Batches API are two of the features that carry special rules when used with Resumable Messages, the Claude API beta behind the header `resumption-2026-10-08`. Tools and message threads are on that list as well.

Streaming gives one concrete SDK difference. A raw stream doesn't fill `incomplete_content`. It marks an unfinished block with `incomplete` set to `true` on `content_block_stop`, and you leave that block out of `content` yourself. The SDK's streaming helpers move the incomplete block from `content` to `incomplete_content` for you.

For batches, read the Message Batches API rules for this beta before porting logic written for individual requests.